explain-model belongs to the Timebase Atlas plugin listed on the Claude marketplace. It reads a Timebase Atlas domain or library and explains the structure in plain language. The listing names topics that the explanation covers, including the type hierarchy, what each type carries, how the types relate to one another, and which libraries the model builds on.